A choir director's assistant works inside an online sheet-music editor. The toolbar icons for sharp, flat, and natural are only a few pixels wide, and in a capture of the whole window they look alike.

The browser use tool (`browser_toolset_20260801`) on the Claude API covers this with `zoom`. Where `screenshot` captures the full viewport, `zoom` crops one `region`, upscales it, and returns it as an `image` block for closer inspection of small text or controls. The `region` is four viewport-pixel values in the order `[x0, y0, x1, y1]`. A supported model such as `claude-opus-5-5` could inspect the toolbar with:

```json
{ "region": [20, 60, 420, 110] }
```

The application's browser code does the cropping and upscaling. It should also validate the coordinates against its viewport, because the API doesn't. An optional `tab_id` picks a tab other than the active one.